A person who forgets to tag Claude in a Slack message might go back and add `@Claude` by changing the text already posted. No task begins as a result, and Claude is not addressed anew. Starting a working session takes a message that is sent with `@Claude` and the request in it. Claude Tag does not treat a message edit as a new task, whatever mention the edit adds.